# Questions server authors ask about MCP elicitation

These answers apply to the 2026-07-28 Model Context Protocol (MCP) specification.

**My server needs something from the user partway through its work. Which feature fits?**
Elicitation. It gives servers a standard way to request more information from users via the client, nested inside other MCP server features. The server gathers information as the need arises, and the client retains control over the interaction and over what data is shared.

**How does the question get sent?**
While processing a client request, the server MAY send an `InputRequiredResult` holding an `elicitation/create` request.

**Can I ask for an email address or username in a form?**
General contact and profile information, such as a name, email address or username, is not categorically barred from form mode, the mode that collects structured data through the client. Asking is at the server's discretion, provided the user is able to review and decline. The prohibition concerns sensitive information, defined as secrets and credentials that grant access or authorize transactions. Those require URL mode, which sends the user to an external URL.

**I only want the user's approval. Do I need a field for it?**
No field is needed. Give `requestedSchema`, the schema of the expected response, an empty `properties` object and explain the decision in `message`:

```json
{
  "method": "elicitation/create",
  "params": {
    "mode": "form",
    "message": "Publish this draft now?",
    "requestedSchema": { "type": "object", "properties": {} }
  }
}
```

An accepted response then contains `"content": {}`.